The Claude Skills Cookbook's `skills/` folder, in the anthropics/claude-cookbooks repository, is laid out in five directories. `notebooks/` holds the Jupyter notebooks, `sample_data/` the financial datasets, `custom_skills/` the reader's custom skills, `outputs/` the generated files and `docs/` the documentation. Inside `custom_skills/` are three subfolders: `financial_analyzer/`, `brand_guidelines/` and `report_generator/`. At the top level sit `requirements.txt`, which lists Python dependencies, and `.env.example`, an environment template.